Before a weekend migration, Elena switched off delivery of Claude spans to her ticketing company's collector. She expected the missed spans to arrive once she turned delivery back on, but the dashboards show an empty stretch.

The gap is permanent. A telemetry destination, the OpenTelemetry endpoint managed through the Claude API's beta organization endpoints, has a `state` of `enabled` or `disabled`. While it is disabled, the API delivers nothing to it, and spans produced in that period aren't delivered later.

A disabled state also carries a read-only `reason`. During Elena's weekend, it looked like this:

```json
{"type": "disabled", "reason": {"type": "caller"}}
```

`caller` means that an update set `state` to `disabled`. The other three reasons, `sustained_failure`, `invalid_address` and `redirect`, mean that the API disabled the destination itself.